Cloud bills at a recipe-planning startup keep climbing because old agent conversations hold disks that nobody uses. A developer is about to write a cron job to sweep them.

Self-hosted Claude Managed Agents on Kubernetes has a setting for sessions that nobody archives: `dispatcher.retentionDays` in `cma-values.yaml`. The default, `0`, is off.

```yaml
dispatcher:
  retentionDays: 21
```

The dispatcher, which manages sandbox pods, can then delete a volume once its session's sandbox has been stopped that many days. The session's next sandbox starts without its `/workspace` files, apart from new clones of its repositories.

Choose more days than a session's longest wait for a message plus your longest outage. Days stopped before you set the value also count, so deletion can start within about 5 minutes of applying it. The dispatcher can keep a volume longer, so archive any session whose files must go.